**Decision guide: does the Boltz plugin match your task?**

The Claude plugin marketplace on claude.com includes a listing for a plugin named Boltz. The questions below compare a task against what that listing says the plugin does.

*Is the task one of the three that the plugin covers?* According to its marketplace entry, the Boltz plugin supports predicting structures, screening molecules and proteins, and designing binders. A binder is a molecule made to attach to a target. A researcher who needs a predicted structure, a screen of molecules or proteins, or a newly designed binder has a task that the listing names directly.

*Do you work in Claude Code?* The listing places all three capabilities there: users run this work with Boltz from Claude Code.

*Do you want to read the plugin before installing it?* The entry at https://claude.com/marketplace/plugins/boltz has a plugin source field with a "View source" link, shown together with the option to install.

*How many installs does it have?* The page reports an install count, which stood at 197 when the listing was captured.

When the task is structure prediction, molecule or protein screening, or binder design, and Claude Code is the working environment, the Boltz plugin's description covers the case.